**We archived a few Workspaces last quarter and now they don't show up when I list Workspaces through the Claude API. Are they gone from the listing for good?**

They are hidden by default, and you can bring them back into the results. The List Workspaces endpoint, `GET /v1/organizations/workspaces`, has a boolean query parameter named `include_archived` whose default is false, so archived Workspaces are left out unless you ask for them. Set it to true:

```bash
curl "https://api.anthropic.com/v1/organizations/workspaces?include_archived=true" \
    -H 'anthropic-version: 2026-10-21' \
    -H "Authorization: Bearer $ANTHROPIC_API_KEY"
```

The setting also applies when you request particular Workspaces with the `ids[]` filter. Naming an archived Workspace's ID there won't return it unless `include_archived` is true as well.